**`--expected-spawn-seconds`**

`--expected-spawn-seconds` sets the server-side lease for spawn requests handled by the Claude Code self-hosted runner orchestrator, which boots on-demand runners in self-hosted environments (public beta, Team and Enterprise plans). Set it to at least your p99 time from the moment the orchestrator receives a spawn request until the runner registers, counting any wait for platform capacity along with boot time. The work order, the signed JWT a new runner registers with, expires with the lease, so a slower workload's runner can't register. Every orchestrator replica must use the same value.